The AWS-linked Claude account for a translation-memory tool was set up with `dev@example.com`. The team would like a shared records mailbox to get the acceptance receipt as well, and someone also suggests an outside adviser's address at a different company.

On Claude Platform on AWS, accepting Anthropic's Business Associate Agreement (BAA) for HIPAA readiness sends a record to the account setup address. One more address can receive a copy, under these rules:

- It has to be entered before accepting.
- It must be in the same domain as the setup address, so `records@example.com` qualifies and the adviser's address doesn't.
- If the setup address uses a public email provider, no second address can be added.

If any workspace has a customer-managed encryption key, Anthropic might not email the record; the BAA can then be downloaded from the **HIPAA compliance** card.